**Stopping one-to-one Slack direct messages to Claude**

An admin on the Team plan who has silenced Claude in Slack channels with **Respond in channels** will find that members with a connected Claude account can still message Claude one-to-one. Ending those conversations takes a second change in the admin settings for Claude Tag, the product behind `@Claude` in Slack. Open `claude.ai/admin-settings/claude-tag`, find the **Direct messages** row, click **Edit**, and switch off **Allow direct messages**.